A Claude for Government user may be blocked from sending new messages while their 5-hour and 7-day windows both show room to spare. Two organization-level causes explain this. The shared credit balance, which the organization also draws from when the user's assigned allowance package is a self-managed seat tier, may be exhausted, or the organization may have hit a spend cap set by the tenant administrator. Neither condition shows up on the **Usage** page, which displays personal limits only.